Calling `send_slack_alert` or a subagent separately for each of N products costs N model round-trips just to fill a template. A request such as "send a personalized alert for each of the top 10" is therefore handled in the StockPilot workshop with one template fill per SKU and a single Bash command that appends all the lines to the outbox, as in this sketch using rows from `batch_days_of_cover.py`:

```bash
python -c '
import json
rows = [...top-10 from batch_days_of_cover.py...]
with open("/mnt/user/sinks/outbox.jsonl", "a") as f:
    for r in rows:
        f.write(json.dumps({"channel": "ops", "sku": r["sku"],
                            "message": f":warning: Low stock — {r[\"sku\"]} ..."}) + "\n")
'
```

The notify-templates skill prescribes this when a task explicitly asks for per-SKU alerts.